Four thousand highly variable genes is the default size of the RNA feature set that reaches MultiVI in the bio-research plugin's complete multiome pipeline. Before the selection, genes go through scanpy's filter with `min_cells=3` and the counts are saved to a layer named `"counts"`; afterwards the data is cut down to the genes flagged as highly variable.

```python
sc.pp.filter_genes(adata_rna, min_cells=3)
adata_rna.layers["counts"] = adata_rna.X.copy()
```

This RNA preparation belongs to `analyze_multiome` in the scvi-tools skill's MultiVI reference, where the `n_top_genes=4000` argument sets the gene count.